A developer at a software firm is building a permit-review feature for a federal customer whose contract calls for a FedRAMP High environment (FedRAMP certifies cloud services). His prototype calls Claude with a key from Anthropic, and he wonders whether paying through AWS would be enough to qualify.

It would not. The Claude API from Anthropic is not FedRAMP authorized today, and that includes Claude Platform on AWS, which is the Claude API with AWS billing. Anthropic names two routes to the Claude API at FedRAMP High: Amazon Bedrock in AWS GovCloud, and Google Vertex with Assured Workloads. Its guidance is to use Bedrock or Vertex whenever a FedRAMP environment is needed. He should move the feature's model calls to one of those two services before delivering it.